Following a merger, a trail-mapping company may move its infrastructure from Amazon's cloud to Google's. Its app has a debugging view that follows each route-planning agent separately, and the lead developer asks whether that view ties the team to one provider.

The view depends on session threads in Claude Managed Agents, where every agent in a multiagent session has its own thread and event stream. Four platforms offer them:

- Claude API
- Amazon Bedrock
- Claude Platform on AWS
- Claude Models on Google Cloud (Anthropic managed)

All four carry beta status, so none of them offers the feature as a non-beta alternative, and the required beta header is `managed-agents-2026-04-01`. For the Google option, the offering to look for is specifically Claude Models on Google Cloud (Anthropic managed).